# Practice problems: find the missing scope

Each problem gives the scopes on an Enterprise Admin API key for Claude Enterprise and a task. Decide whether the key can do the task, then check the answer.

**1.** The key holds `write:plugins`. The task is to upload a plugin version and then download plugin files.

*Answer:* The upload is allowed and the download is not. A write or delete scope doesn't include the read endpoints, so `read:plugins` must be selected alongside it.

**2.** The key holds `write:ip_allowlist`. The task is to read the organization's IP allowlist and replace it (these endpoints are in beta).

*Answer:* Both steps are allowed. This is the single write scope that also reads.

**3.** The key holds `read:org_audit`. The task is to pull a usage report and each member's spend limit.

*Answer:* Neither is allowed. This read-only scope is meant for security audits and excludes the analytics APIs and the Spend Limits API.

**4.** Does problem 3 require two separate keys, one per API?

*Answer:* No. `read:analytics` and `read:spend_limits` can sit on the same key, because one key can hold scopes from several APIs.

**5.** The key holds only `read:compliance_org_data`, and the Compliance API is on. The task is to see who made a Security posture attestation.

*Answer:* The key reads Security posture but lacks what it needs to see who attested. Adding `read:compliance_user_data` completes the required pair, and `read:org_audit` is the alternative. Either way, the information appears only where the endpoint returns it for the organization.